A three-part quote request reaches Chiara, who leads an estimating team. Two parts suit the plant and the first does not. She wants the colleague building the quote next week to price only the right two.

The customer-inquiry-intake skill in the Claude for Manufacturing plugin scores each line and then rolls up. Every line of the request gets its own `line_recommendation`. The inquiry's overall recommendation is one of `bid`, `no_bid` or `partial`. Each entry in `would_change_recommendation`, which lists the unanswered questions that would change the recommendation, names the line it moves.

A verdict such as "No-bid line 1" must live in those fields and never only in prose. The reason is downstream: the plugin's `quote-build` skill reads the fields to decide which lines to quote.